Planning to keep skills in a GitHub repository's `.claude/skills` directory? Check the sandbox type before relying on that layout. In Claude Managed Agents (beta), the skills are found by mounting the repository through a `github_repository` resource, and that discovery happens in cloud sandboxes. The option is unavailable in self-hosted sandboxes, which don't support GitHub repository resources at all.